**Where the "try harder" setting lives**

Converting knitting patterns between garment sizes takes careful arithmetic, so a craft app's developer wants Claude to work more thoroughly on it. She adds a setting beside `Model` and `MaxTokens` in her C# request, and the project stops compiling.

The setting she wants is effort, and in the Claude C# SDK it is not a top-level property of `MessageCreateParams`. It is nested under `OutputConfig`:

```csharp
var response = await client.Messages.Create(new MessageCreateParams {
    Model = "claude-opus-5-6",
    MaxTokens = 16000,
    OutputConfig = new OutputConfig { Effort = Effort.High },
    Messages = [new UserMessageParam { Content = patternText }],
});
```

The property's type, `ApiEnum<string, Effort>`, may look as though it needs a wrapper object. It doesn't, because an implicit conversion from the enum exists and `Effort.High` can be assigned directly.